Two siblings compare their screens over dinner. One, a paying subscriber who works as a property surveyor, can already hand Claude a spreadsheet job from an ordinary chat on his phone. The other uses Claude without paying, sees no difference yet, and asks whether something is broken.

The order of the rollout explains the gap. When Anthropic announced that Claude Cowork and chat are now one Claude, meaning everything Cowork does is available from any conversation, it said the change would reach Pro, Max, and Ultra plans first. Those plans were to get it on web, desktop, and mobile over the weeks following the announcement. Team and Free plans follow, Anthropic said, so her Free account comes after his. There is nothing for either sibling to turn on.